The inventory that a coffee roaster's developer drew up covers only the deployments currently running. A paused staging copy and a second copy on the same cluster were left off, since they seemed unimportant.

Both belong on it. Before a certificate authority (CA) is revoked on a Claude Enterprise MCP tunnel, the list of CAs in use has to include each install of the tunnel, even stopped ones and ones that share a cluster or host with another.

The developer prints the CA fingerprint separately for each. On Helm, that means using the install's own name and cluster context; on Docker Compose, it means working from the install's own deployment directory. An added Docker Compose host uses the CA of its first host. A CA revoked while an install still uses it makes that install's requests fail immediately. For research preview tunnels, release 3.0.0 is the minimum.